# Worked example: calming one busy thread with Claude Tag

Priya's team uses Claude Tag, Claude in Slack, in its releases channel. She asks Claude to look into a broken deploy, and replies start arriving in the thread under the name `Claude [debugging a failing deploy]`. The square brackets tell her that a working session is handling that task in the thread, and a different task would show a different description. Elsewhere in the channel, replies signed only **Claude** come from its ambient presence, including the unprompted ones.

**Step 1: mention-only in the thread.** Teammates begin discussing rollout timing among themselves, and Claude is still following along. Priya writes in the thread:

```text
@Claude only respond when I @-mention you
```

Claude stops following this thread. Nothing changes for the rest of the channel.

**Step 2: the stronger option.** Had Priya wanted the thread silenced entirely, she could have used the `!mute` command there. It acts on a single thread, and at the channel's top level it does nothing. Selecting the thumbs-down button under one of Claude's replies also mutes the thread.

**Step 3: bringing Claude back after `!mute`.** Either of two messages turns the thread back on: an @-mention that carries a request, or this command:

```text
@Claude !unmute
```

**Step 4: checking the channel.** Later, Priya wants to know what governs replies in the channel. She opens its Configure page and reads **How Claude participates**, the setting that controls when Claude replies to the channel's messages. To see an instruction Claude saved, she asks:

```text
@Claude what do you remember about responding in this channel?
```